An IT engineer at a furniture retailer is building an internal onboarding tool that should invite new hires to the company's Claude Enterprise organization on claude.ai. A colleague's notes say to create an admin key in the Claude Console, but those notes were written for a different kind of organization.

The Admin API on Claude Platform handles member and invite management by code, and it serves both Claude Console and Claude Enterprise organizations. The credential differs between them. A Claude Enterprise organization authenticates with an Enterprise Admin API key in place of a Console Admin API key, and that key is created in claude.ai.

With the Enterprise Admin API key, the tool can call the members, invites, and organization info (`/v1/organizations/me`) endpoints. Enterprise-only endpoints such as groups and custom-role reads are also open to Claude Enterprise organizations. Organizations on the claude.ai Team plan cannot use the Admin API.